While writing a Python script that books tutoring sessions through Claude, a developer keeps pasting her API key into the file and deleting it before each commit. The Anthropic Python SDK removes that chore, because its client picks up the key from the environment.

She sets the environment variable `ANTHROPIC_API_KEY` where the script runs and builds the client with no arguments:

```python
import anthropic

client = anthropic.Anthropic()

response = client.messages.create(
    model="claude-opus-5-6",
    max_tokens=1024,
    messages=[{"role": "user", "content": "Draft a reminder for Monday's tutoring session."}],
)
```

The call `anthropic.Anthropic()` reads `ANTHROPIC_API_KEY` and returns the client, the object through which her code sends requests to the Claude API. The key no longer appears in the script.